# Decision Guide: Choosing a Tag or Marker in the litigation-legal Chronology Skill

The `/chronology` skill, part of the litigation-legal plugin in Anthropic's claude-for-legal repository, has Claude label each timeline event by significance and mark whatever remains unconfirmed. These questions follow its rules.

**Is the event part of the case theory's pivot fact, or a key fact for or against the client?** Tag it 🔴 Key, a tag reserved for events that would genuinely move a factfinder. If all 300 entries in a chronology were 🔴, the tags would tell counsel nothing, so doubt resolves to 🟡.

**Does it supply context, show a pattern, or back a secondary argument?** Tag it 🟡 Relevant.

**Does it round out the record without being headed for the brief?** Tag it ⚪ Background.

**Does it fall between two tiers (🔴 and 🟡, or 🟡 and ⚪)?** Use the lower one and add `[SME VERIFY — borderline significance call]` inline. Counsel's judgment overrides the skill's call. The skill reasons that confident over-tagging is less useful than surfaced uncertainty.

**Is something else unsettled?** The template defines four markers:

| Open issue | Marker |
|---|---|
| A date, attendee list or content not yet confirmed against the underlying document | `[VERIFY: ...]` |
| A legal characterization | `[UNCERTAIN: ...]` |
| A missing Bates, exhibit or deposition page:line citation | `[CITE NEEDED: ...]` |
| Privilege status or a borderline significance call needing counsel's judgment | `[SME VERIFY: ...]` |

**Is the entry about to be used externally?** The working chronology template states that significance tags and 🔒 privilege flags are first-pass reads. They require `[SME VERIFY]` before use in briefs, a statement of facts, a board memo or an outside counsel deliverable.